**Runbook: tuning a spending alert built on the legacy Usage and Cost API**

Budget monitoring, where an alert fires once spending crosses a threshold, is one of the common uses of the legacy Usage and Cost API, alongside daily token reports, workspace chargebacks, prompt caching measurement and CSV exports for finance. The Claude Cookbook (https://platform.claude.com/cookbook) has detailed implementations. This runbook is for operators of an existing alert in a Claude Console organization; a new build should use the Usage and Cost Analytics API (beta).

1. **Express the threshold in the right unit.** `/v1/organizations/cost_report` returns USD as decimal strings in cents, covering token usage, web search and code execution. A $200 daily threshold compares against 20000.

2. **Evaluate cost rules per day.** The cost endpoint has only `1d` buckets, so it cannot drive an hourly spending rule. For a signal within the day, watch token counts from `/v1/organizations/usage_report/messages`, which also offers `1m` and `1h` buckets.

3. **Allow for lag in token counts.** Usage normally becomes visible within about 30 minutes after a request finishes, sometimes later. The current UTC minute, hour or day is excluded because a bucket is returned only once it has ended. A bucket that closed in roughly the past half hour may still be empty or partial, so a low reading there is not evidence that traffic dropped.

4. **Keep steady polling at once per minute.** That is the rate supported for sustained use. Faster calls are acceptable in short bursts, for example while downloading paginated data.

5. **Cache for viewers.** If the alert feeds a dashboard that updates often, serve it from cached results.